# Design Note: Choosing the Boundaries of an Agent Skill

**Question.** How much should a single Agent Skill cover?

**Constraint.** On activation, the full body of a skill's `SKILL.md` file enters the agent's context window. It shares that window with system context, conversation history and whichever other skills are active, and every token of it competes for attention with the rest.

**Principle.** Treat the decision as you would treat deciding what a function does. A skill should encapsulate one coherent unit of work and compose well with other skills.

**Failure on the narrow side.** If skills are cut too small, one task forces several of them to load. The risks are overhead and instructions that conflict.

**Failure on the broad side.** A skill that takes in too much becomes hard to activate precisely.

**Illustration.** Querying a database and formatting the results may form one coherent unit. Adding database administration to the same skill is probably trying to do too much.

**Trimming inside the boundary.** Once the scope is set, question each piece of content: "Would the agent get this wrong without this instruction?" A no means the content is cut, and uncertainty means it gets tested. The same reasoning extends to the skill as a whole, because an agent that already handles the entire task well unaided may be gaining nothing from it.